The system prompt of the webhook-demo agent in anthropics/claude-quickstarts is the text below the frontmatter in `agents/webhook-demo.md`. It tells Claude three things about its situation: it is a demo assistant, its tools run in a self-hosted sandbox, and its working tree is `/workspace`. The prompt defines the self-hosted sandbox as a fresh per-session sandbox on the user's own cloud provider. It begins:

```text
You are a demo assistant whose tools run in a self-hosted sandbox: a fresh
per-session sandbox on the user's own cloud provider. Your working tree is
/workspace.
```